# Deployment note: what fills an Inference hooks request body, and what must let it through

Inference hooks, available to Claude Enterprise organizations only, `POST` a JSON transcript to your AI security server and wait for a verdict. Knowing what the body holds explains the limits that your proxy and framework need.

**In the body.** The conversation up to the current model call is sent without truncation: message text, tool calls and their results, prior turns, and text extracted from attachments. Long conversations with large attachments yield large requests.

**Not in the body.** System prompts, tool definitions, and Claude's hidden reasoning are never part of the transcript, so they add no size and can't be inspected.

**A misleading number.** An `attachment` block's `size_bytes` gives the size of the original file, not the amount of data in the block. The block carries `text` when it is available (extracted document text, an audio transcript, or link metadata, for instance), along with `media_type` and `file_name`, the original name or path. Any of these may be `null`. An image has neither a `file_name` nor `text` value.

**Limits to check.**

| Item | Size |
| --- | --- |
| Protocol maximum | 64 MiB |
| Typical ceiling, set by the model's context window | about 10 MB |
| nginx `client_max_body_size` default | 1 MB |
| Express `express.json()` default | 100 kB |

Both defaults fall far below what a real conversation can produce, so raise them at every layer in front of the policy code. A body that gets rejected is recorded as a webhook failure. If failure handling is set to **Allow the request**, that oversized prompt proceeds to the model with no inspection.